# Worked example: one call to a user-defined tool on the Claude API

A retailer's support assistant needs to check order status in the company database. The logic is specific to the application, so the developer creates a user-defined tool named `lookup_order`. With this kind of tool, the developer writes the schema, runs the code and returns the results. It is the most common arrangement and makes up the vast majority of tool-use traffic.

**Define the schema.** The request's `tools` array includes `lookup_order`, whose schema takes an order number. The user message asks, "Has order A-1042 shipped?"

**Handle the callback.** Claude chooses to call the tool, and the API response contains a `tool_use` block. The block gives the tool name, `lookup_order`, and a JSON object of arguments:

```json
{"order_number": "A-1042"}
```

The application extracts `order_number` and runs its database query. A different tool could make an HTTP call or write a file at this point, and the flow would be unchanged.

**Return a result.** The query reports that the order has shipped. The application puts that output in a `tool_result` block on its next request, and Claude can then answer the customer.

## What Claude received

Two things about the tool reached the model: the schema and the returned result. The function that queries the database stayed in the application, because Claude never receives a user-defined tool's implementation.

## Why the steps look familiar

Defining a schema, handling a callback and returning a result is how an engineer integrates any typed interface. The one new element is the caller. Here it was a language model that selected `lookup_order` based on the customer's question.